**Q: New here. What does the fraud-review agent in the Claude Cookbook's MongoDB Atlas example actually do from start to finish?**

It is a Claude Managed Agent, meaning Anthropic runs the agent loop, and it reviews flagged transactions. Each recommendation is grounded in MongoDB retrieval signals, which reach the agent as host-side custom tools: the agent calls a tool, and your own Python process queries the database and returns the result. The cookbook calls this connection style Path A. On risky cases the agent pauses for a human. Decisions and an append-only audit trail are then written back to the same MongoDB Atlas cluster that served the retrieval, so one cluster acts as both retrieval engine and system of record.